An unusually cheap session pulled one average down in Anthropic's August 24, 2026 triage-agent test. After compaction had summarized the conversation, Claude Sonnet 5 called the search tool incorrectly, received empty results, and finished at $0.82 USD. Anthropic kept it in; leaving it out raises the group's mean to $0.98 USD. With it counted, the group cost $0.20 USD more per session than editing just after compaction (95% confidence interval $0.11 to $0.29 USD) and spent $0.23 USD rewriting cached tokens. That group was the mid-session arm, which switched effort and added a tool partway through.